Five engineers maintain the infrastructure for a real-estate listing assistant, and each has different keys and logins in their shell. The same Terraform configuration ends up running under whichever credential happens to be around. Their workaround is a checklist in the team wiki.

The Anthropic Terraform provider on the Claude API can settle this inside the configuration. Setting the `profile` argument in the provider block makes the configuration always use that one named profile, and the block then ignores every other credential in the environment.

```hcl
provider "anthropic" {
  profile = "listings"
}
```

With this argument present, an exported `ANTHROPIC_API_KEY` or `ANTHROPIC_AUTH_TOKEN` no longer takes over. Without it, either variable would win over a profile, with no warning from the provider. The value, here `listings`, is the profile's name and not a secret.